A developer building a homework helper for young children has a working prototype and is reconsidering which model sits behind it. RileyBot, a K-12 learning assistant built by Caterham School's subsidiary Sphinx AI, faced that choice. According to Anthropic's case study, RileyBot launched on one of OpenAI's GPT models and soon discovered that the safety measures were insufficient for younger students. The team then found a compliant solution in Claude. Two things set Claude apart in the case study's account: its robust focus on safety, and Anthropic's willingness to engage on educational use cases. For the developer, RileyBot's experience shows that the provider's engagement with the use case counted alongside the model itself. The assessment of the GPT model is RileyBot's, as Anthropic reports it.